**Placement of a late result by response type**

Late result placement in the Claude API's async tools, meaning which `user` message carries a slow call's follow-up `tool_result`, is set by Claude's most recent response:

- Tool calls in the response: the late result joins the message that answers them.
- Turn ended: the late result may form the entire message, unless the response was empty.
- A server tool call or MCP connector call still lacking a result: this case has its own handling, separate from the two above.